# Keeping the interns' experiments small

Rosalind runs engineering at a market research agency. Summer interns will experiment with the Claude API, and she wants their request rate held below what the whole company is allowed.

Workspaces handle this. A workspace partitions API keys, spend limits, rate limits and usage reporting inside one Claude Console organization. It inherits the organization's rate limits, so a freshly created intern workspace has the same values as the organization. An admin can then cap that workspace lower, and this is done in the Claude Console.

Rosalind creates a workspace for the interns, adds them as members, and sets the lower cap in the Console. To confirm it afterward, she can use the Admin API with admin credentials: `client.beta.organization.workspaces.rate_limits.list(workspace.id)` in the Python SDK (`anthropic>=1.1.0`) returns just the values that were overridden for that workspace.